**Claude's thinking as a check on skill loading**

Claude's thinking shows whether an uploaded custom skill is being loaded. A custom skill is a `SKILL.md` file of instructions, with optional scripts and reference files, that Claude pulls in when a request matches its description. Once the skill is uploaded and turned on in claude.ai or the desktop app, send prompts that ought to trigger it and read the thinking to confirm the load. When the skill goes unused on a prompt where you expected it, revise its description and try again.